A wedding-planning app drafts seating notes and vendor emails with the Claude API. Its error handler sleeps five seconds after any 429 response and tries again. Sometimes the second attempt fails too, and the developer has started nudging the number up by guesswork.

The API can state the delay itself. The `retry-after` response header holds the number of seconds to wait until the request can be retried, and retries sent earlier might fail. The handler should read that value and pause for at least that long.

It must also cope with the header being absent, because not every 429 carries it. The 429 returned for the spend cap, the organization's monthly maximum on API spending, never includes `retry-after`. Code that assumes the header always exists will break on that response, so the handler needs a separate branch for a 429 that has no wait time attached.